Motley AI, a Claude marketplace plugin for querying business data through a semantic layer of shared metric definitions, provides 13 tools. In the alphabetical order of its listing, they are:

```
create_model
delete
edit_model
get_identity
inspect
list_resources
query
report_feedback
resolve_feedback
save_memory
search
show_feedback
show_session
```

Using the plugin requires a Motley account.